# True or false: six claims about Claude Managed Agents webhooks

Test your understanding of webhooks in Claude Managed Agents, a beta feature that uses the `managed-agents-2026-04-01` header.

**"I can look up the signing secret again later."** False. The `whsec_`-prefixed, 32-byte secret is generated when the endpoint is created and displayed only once. Store it securely, because verifying deliveries depends on it.

**"Any reachable URL works, and it gets every event."** False on both counts. The URL must be HTTPS on port 443 with a hostname that resolves publicly, and the endpoint gets only the `data.type` values in its subscription list.

**"Payload structure varies with the event type."** False. Every payload has `"type": "event"`, an `id` such as `whe_...` and `created_at` at the top level. Its `data` object holds `type` (for example `session.status_idled`), the resource `id` (for example `sesn_...`), `organization_id` and `workspace_id`.

**"`webhook-timestamp` tells me when the event occurred."** False. That header is set when an attempt is signed and is regenerated for each retry, which keeps retries from failing the SDK's freshness check. The event time is `created_at` (`createdAt` in Java and PHP, `CreatedAt` in C# and Go).

**"A `memory_store.created` event can describe a store I didn't create myself."** True. It also fires when an Anthropic-operated process clones one of your existing stores. The other two memory store events are `memory_store.archived`, which stays silent on a repeat archival, and `memory_store.deleted`, which fires even for a store that was already archived.

**"Deleting a memory store sends an event for each memory inside it."** False. Memories and memory versions never emit webhook events. The deletion cascades to them, and one `memory_store.deleted` event is the whole signal. Nothing is left to fetch, so treat it as final.